Over several months, a grant writer named Luis has added to the standing instructions of his Claude project every time he started a new task: one paragraph for a budget narrative, another for a thank-you letter, another for a single funder's word count. The instructions are now very long. They should be trimmed, since concise project instructions leave more of the context window (the information Claude can work with in one chat) available for the work, and help with usage limits too. Claude performs best when project instructions hold three things: general context about the project, key guidelines, and Claude's role. Luis can keep a short description of the nonprofit, its style rules, and Claude's job as an editor. Task-specific directions, like that funder's word count, belong in the chat itself.